**Fixing the cross-organization 403 in Claude Code and the Claude Agent SDK**

The cross-organization 403 error can appear in Claude Code or the Claude Agent SDK when a conversation from another organization is continued. Begin by unsetting any key or token from an organization other than the conversation's own, since it can override your other credentials. Then authenticate to the originating organization. On your own machine, sign in to it. In a workload such as a CI job or server, use its Workload Identity Federation settings. With no sign-in or federation settings for it, use one of its Developer API keys.